A configuration file pointing at `bedrock-runtime.{region}.amazonaws.com` sends Claude traffic to Amazon Bedrock's `bedrock-runtime` offering. One pointing at `bedrock-mantle.{region}.api.aws` also uses Amazon Bedrock, through `bedrock-mantle`. The `api.aws` suffix alone does not identify Bedrock, because `aws-external-anthropic.{region}.api.aws` shares it. That third base URL belongs to Claude Platform on AWS, the offering operated by Anthropic.